**Q: Besides band breaches, what else gets flagged in drift analysis? And can I describe the 10% concentration line as the usual threshold?**

The drift analysis in the `portfolio-rebalance-review` skill of Claude for Financial Advisors also flags cash drag, style drift within an asset class, and concentrated single positions above 10% of the household. On wording, the skill doesn't support that description. It calls the line "this review's 10%-of-household flag" and tells Claude to name it as this review's own, never as a standard or usual threshold.